**`eager_tool_dispatch`**

`eager_tool_dispatch` governs when tool calls start in `shopping_agent_runtime`, the Messages API turn loop of the shopping agent in the anthropics/commerce-agents repository. Tool calls dispatch eagerly: each one executes the moment its content block closes in the model's streamed output, while the model is still writing the rest of that round. It is one of the behaviors that the runtime adds on top of the tool executor, `shopping_agent.executor`.